**Q: My PeakVI clusters are poor. I assume the answer is to keep every peak and leave the values as they are, so no information is lost?**

The advice runs the other way on both points. For poor clustering with PeakVI, the scvi-tools troubleshooting guide in Anthropic's Bio-Research plugin (anthropics/knowledge-work-plugins) recommends keeping the more variable peaks, selected with scikit-learn's `VarianceThreshold` at a threshold of 0.05. Its second fix is to binarize the data, so that every value above zero becomes 1 and the rest become 0, stored as `np.float32`.

```python
from sklearn.feature_selection import VarianceThreshold
selector = VarianceThreshold(threshold=0.05)
adata = adata[:, selector.fit(adata.X).get_support()].copy()

adata.X = (adata.X > 0).astype(np.float32)
```